A reference such as `cust-123` can be recorded on an end customer's Claude API user profile at creation. In the Python SDK it goes under the `reference_id` key of a dictionary passed as `external_user_details`. What the company is called goes in `name`, and the fact that it buys API access from you is expressed by `access_type="passthrough"`. All three are passed to `client.user_profiles.create`, with `client` being the SDK client:

```python
profile = client.user_profiles.create(
    name="Example Corp",
    access_type="passthrough",
    external_user_details={"reference_id": "cust-123"},
)
```